**Managed Agents for scheduled repository review**

Managed Agents provides managed hosting that is configured through the Claude API, making it an alternative to a Claude Agent SDK reviewer that you schedule yourself. It hosts both the agent loop and the agent's workspace. A scheduled deployment, the piece that handles timing, starts a session on a cron cadence you set. Two conditions applied as of the August 26, 2026 Claude Cookbook reviewer recipe: Managed Agents was in beta, and the repository under review enters the hosted session workspace.